claude.ai/directory is the starting point for interactive connectors (MCP Apps), the tools that open and can be used inside a Claude conversation. Anthropic's January 26, 2026 instructions tell users to go to that address and connect to apps listed under the "featured" section to get started.